**When a Bedrock base URL waits for approval**

Whether a user must approve the Bedrock base URL in Claude Desktop on 3P (third-party inference) depends on where the value came from. An MDM profile, the local configuration file and the Enterprise Admin Console can each set it without approval. Delivery from a bootstrap server is different: the value takes effect only once the user accepts it, except when that server's address was set by machine-scoped device management. Administrators can override the default with `trustBootstrapDelivery`. The key subject to this consent rule is `inferenceBedrockBaseUrl`.